**Q: Someone told me the DrugBank connector for Claude is strictly read-only and can't save anything to our account. Is that accurate?**

Not entirely. Querying through the DrugBank connector for Claude is read-only, but the connector can also write to your own DrugBank projects when you ask it to. It can create and edit projects, which are pages of data blocks and note blocks. It can also build landscapes, either with `build_landscape` or with the landscape builder agent, which is reached through `run_agent`. Your organization's administrators can limit which actions are allowed, so what you can do may be narrower than the full set.